# Worked Example: Filtering Only on Mitochondrial Percentage

A researcher wants to drop cells with a high mitochondrial percentage (MT%) and leave other metrics permissive. In the single-cell-rna-qc skill from Anthropic's Bio-Research plugin, custom workflows are the job of the modular files `qc_core.py` and `qc_plotting.py`. These modules are intended for skipped or reordered steps, subset-specific thresholds, conditional logic (such as handling neurons separately), partial runs with metrics and plots only, integration into larger pipelines, and criteria that the command-line parameters cannot express. The imports work when the code runs from `scripts/` or when `scripts/` is on `sys.path`.

```python
import anndata as ad
from qc_core import calculate_qc_metrics, apply_hard_threshold, filter_cells

adata = ad.read_h5ad('input.h5ad')
calculate_qc_metrics(adata, inplace=True)

# Only filter high MT% cells
high_mt = apply_hard_threshold(adata, 'pct_counts_mt', 10, operator='>')
adata_filtered = filter_cells(adata, ~high_mt)
adata_filtered.write('filtered.h5ad')
```

First, `calculate_qc_metrics(adata, mt_pattern, ribo_pattern, hb_pattern, inplace=True)` computes quality control (QC) metrics and annotates the AnnData object. Next, `apply_hard_threshold(adata, metric, threshold, operator='>', verbose=True)` returns a boolean mask, here marking cells whose `pct_counts_mt` exceeds 10. The `~` operator inverts that mask, so `filter_cells(adata, mask, inplace=False)` removes the high-MT% cells. The last line saves the result as `filtered.h5ad`.

Other functions in `qc_core.py` could extend the workflow. For MAD-based outlier detection in place of a hard cutoff, `detect_outliers_mad(adata, metric, n_mads, verbose=True)` also returns a boolean mask. Genes are filtered by detection with `filter_genes(adata, min_cells=20, min_counts=None, inplace=True)`, and `print_qc_summary(adata, label='')` prints summary statistics.